**An older connector and a newer protocol version**

Kwame maintains an in-house MCP (Model Context Protocol) server that his team uses as a connector in Claude Code cloud sessions. After an update, he saw sessions negotiating a protocol version that he hadn't tested yet, and he wants to hold off until he has.

Claude Code 2.1.299 (October 14, 2026) changed cloud session and Remote Control MCP connectors to negotiate MCP protocol version 2026-07-28 by default on installs that fetch no flags. This environment variable opts out:

```bash
MCP_PROTOCOL_NEGOTIATION=legacy
```

The change concerned connectors in cloud sessions and Remote Control, and it set the default for installs that fetch no flags. Kwame can set `MCP_PROTOCOL_NEGOTIATION=legacy` while he tests his server against version 2026-07-28, then remove the variable to return to the default.